Anthropic's clinical-trial-protocol skill directs that the study intervention be discontinued immediately once a pregnancy is confirmed, with no further doses. The pregnancy is followed to its outcome, which may be live birth, miscarriage, elective termination, ectopic pregnancy or stillbirth, and partner pregnancies are followed to outcome as well. Information on infant health at birth is obtained if the participant consents. Where a pregnancy registry exists for the intervention, joining it is encouraged but voluntary.